Kwame's release gate acts on an agent's review result. He wonders what his code should do if the pass-or-fail field were ever absent or oddly shaped, since silence must not look like approval.

With `output_format`, the Claude Agent SDK for Python delivers a reply already validated against the schema. The Claude Cookbook's scheduled repository reviewer still re-checks the two fields its code acts on, `verdict` and `findings`, at the point of use:

```python
def verdict_of(payload):
    match payload:
        case {"verdict": str(value)} if value in VERDICT_VALUES:
            return Verdict(value)
        case _:
            return Verdict.CONCERNS

print("fallbacks:", verdict_of({}), finding_ids({"findings": "not-a-list"}))
# fallbacks: concerns []
```

`Verdict` is the recipe's verdict type and `VERDICT_VALUES` holds the recognized values. A missing or unrecognized verdict reads as `concerns`, the state that draws attention. The companion reader `finding_ids` collects each finding's string `id`, and it returns no ids rather than a partial guess when `findings` is not a list.